A `PreToolUse` hook is an extra requirement for `can_use_tool` on Python Agent SDK versions earlier than 0.2.140. If your code passes a `can_use_tool` permission handler to `query()` on one of those releases, register the hook alongside it and have it return the value below. Its purpose is to keep the input stream open for the handler.

```python
{"continue_": True}
```

The key is spelled `continue_`, with a trailing underscore.